**Q: Tool list for the Managed Agents MCP server quickstart?**

There are nine tools in `managed-agents/mcp-server-typescript`, the MCP server quickstart in Anthropic's claude-quickstarts repository. Eight of them are straight wrappers, each mapping 1:1 to a Claude Managed Agents endpoint:

- `list_agents`
- `get_agent`
- `create_session`
- `send_message`
- `interrupt`
- `get_session`
- `list_events`
- `archive_session`

The ninth tool, `wait_for_idle`, is the exception. It wraps no single endpoint and instead acts as a shim between the SSE stream on which a Managed Agents turn completes and the request/response pattern of MCP.